Roughly 10 million line changes were completed in several months under the oversight of a single engineer, a job the firm involved estimates would have needed several years two years before. Nearly all the edits came from an automatic rewriting tool that engineers built with Claude Code. Coding agents repaired whatever the tests flagged and handled most code review, with engineers checking what the agents did. The project was the trading firm Optiver's migration of an options trading system from C to C++.